Three platforms require you to send identifiers to your Anthropic account team when you split customers who are eligible for zero data retention (ZDR) from those who aren't. Each group's AWS account IDs are sent for Amazon Bedrock. Project numbers, labeled with the group served, are sent for Claude Models on Google Cloud (Google managed). Azure subscription IDs are sent for Microsoft Foundry, where eligible customers use a subscription that has Legacy ZDR. On the Claude API, Claude Platform on AWS, and Claude Models on Google Cloud (Anthropic managed), the dividing unit is instead a separate workspace for each group.